**Writing one Ruby helper that builds the content block for any uploaded file, whether it's a PDF or a screenshot. How much has to branch?**

A single value. When a `client.messages.create` call in the Anthropic Ruby SDK references something uploaded through the Claude Files API, the block's outer `type` is `"document"` for a document such as a PDF and `"image"` for an image. The `source` hash is identical in both cases:

```ruby
def file_block(file, image:)
  { type: image ? "image" : "document", source: { type: "file", file_id: file.id } }
end
```

Here `file` is what `client.files.upload` returned. The inner `type` stays `"file"` for both kinds, so leave it out of the branch. The Files API needs no beta header, and `client.files` requires SDK 1.64.0 or later.